Clicking the submit button on a sheet-music retailer's permission screen should send the shopper onward to finish connecting from Claude. The browser just sits on the same page.

A Content Security Policy can cause this during sign-up from your connector, which is part of signing in with Claude (beta). If the retailer's policy has a `form-action` directive, that directive can block the redirect, and the browser stays put after the form post.

The fix is to add two entries to `form-action`:

- `https://auth.claude.com`
- The origin of Claude's `redirect_uri`

Both belong in the directive, so the developer should confirm that neither is missing before testing the connection again.